**When Claude Desktop drops a delivered Vertex AI base URL**

Suppose a bootstrap server sends Claude Desktop on 3P a Private Service Connect URL for Google Cloud's Agent Platform (formerly Vertex AI), and the URL's origin differs from the origin of `bootstrapUrl`. The app discards that value. An administrator has two ways around the restriction: set `bootstrapOidc`, which removes the limit, or supply the URL through an MDM profile, the local configuration file or the Enterprise Admin Console, where the limit has no effect. This behavior is called origin pinning, and it governs the `inferenceVertexBaseUrl` key.